The SAP HANA CLI plugin for Claude Code is used through natural-language requests once the connection credentials are configured. Its Claude marketplace listing gives eight examples: "What tables exist in my HANA database?", "Show me the most expensive SQL statements", "Export the PRODUCTS table to CSV", "Profile data quality for the ORDERS table", "Compare schemas between DEV and PROD", "List all user privileges and run a security audit", "Check system health and memory usage", and "Generate a CDS entity definition for my table".